The owner of a warehouse business remembers waiting days to hear back after reporting a loss to a previous insurer. Reading about AIG's use of AI to evaluate new risks, she wonders whether any of it reaches the moment when a customer needs help after a loss.

It has begun to. AIG extended Claude to its claims organization through a tool called Claims by AIG Assist. According to Anthropic's AIG case study, early pilots showed two improvements. The time AIG takes to respond to clients after a claim is filed fell from days to hours, and coverage reviews were reduced from hours to minutes. The first result is the one she would notice directly as a client. Both come from early pilots, so they describe those trials as the case study reports them, not every claim that AIG handles.